Without access to Claude in Excel or the Office agent, the tabular-review skill in Anthropic's corporate-legal plugin still needs a way to produce its spreadsheet. Its Excel Output Spec directs Claude to openpyxl in that case, tested with `python3 -c "import openpyxl"`. A missing installation leaves two options: offering the user the install command below, or falling back to CSV.

```
pip3 install openpyxl
```